Kwame builds an inventory assistant for a hardware store. His earlier code sent the complete conversation on each call, and he wants the same arrangement now that the SDK runs the tool loop for him. He also plans to swap the system prompt partway through a run.

In the Anthropic TypeScript SDK, the beta tool runner keeps its conversation in a message thread by default. Passing `thread: false` to `toolRunner()` turns that off, and the whole history then goes out with every request. The setting covers his second plan too: `system` and `tools` cannot change during a run unless the runner was created with `thread: false`. Below, `anthropic` is the client and `stockTool` is his tool.

```ts
const runner = anthropic.beta.messages.toolRunner({
  model: 'claude-sonnet-5-6',
  max_tokens: 1000,
  thread: false,
  messages: [{ role: 'user', content: 'Do we have M6 bolts in stock?' }],
  tools: [stockTool],
});
```